`.claude/skills/SKILL.md` is one of the paths that Claude Managed Agents (beta) doesn't discover when a session starts with a mounted GitHub repository, because no skill directory surrounds the file. `.claude/skills/tools/code-review/SKILL.md` is passed over as well, since it's nested more than one directory level deep. `skills/code-review/SKILL.md` fails for a third reason: its `skills` directory sits outside `.claude`. Each of these departs from the one layout that the scan accepts, `.claude/skills/<skill-name>/SKILL.md` at the repository root.